**The audit only found a low-severity bug in some experimental code, so surely it isn't worth gating?**

The Default Attack Surface Reduction stage of the Claude Security plugin's attack-surface-analysis skill takes the opposite view. According to the skill, the severity of individual bugs found in candidate code (code reachable by default but unused by default functionality) is not the point. In its words, "even a low-severity bug in experimental code underscores that such code should not be reachable without explicit enablement." The stage is not a bug hunt. Its reasoning is that a vulnerability report removes one bug, while a reachability gate puts every bug in the gated code, including those not yet found, out of an attacker's reach.